An agent that depends on its earlier reasoning at every step should finish the conversation on the Claude model that wrote the thinking blocks. Handing a turn to an older model that cannot read those blocks means that the turn proceeds without them, which a product may accept when it needs the older model there. Where the loss is unacceptable, pick a model when a new conversation begins and hold it until the end. Under preserved thinking on the Claude API, this policy is switching models at conversation boundaries.